Good defaults and careful operation both contribute to a secure tunnel stack. An operator's configuration and day-to-day running of the deployment affect its overall security, even though the architecture already supplies IP validation, end-to-end encryption and outbound-only connectivity. These three protections are the defaults of MCP tunnels on Claude Platform. Since the feature is a research preview, a developer submits the form at claude.com/form/mcp-tunnels to ask for access.